Shares is the Plugins API resource that reports who a member of a Claude Enterprise organization has shared their own plugin with. It has a single endpoint, `GET /v1/organizations/plugins/{plugin_id}/shares`, and it is read-only. An integration can view a plugin's shares through it, but the resource offers no `POST` or `DELETE` endpoint for adding or removing them.